Thirty days for high- and critical-severity issues and 45 days for every other issue: these are the disclosure windows that Anthropic announced to replace its earlier 90-day window. Both groups of vulnerabilities get a shorter period than before, and the most severe ones get the shortest. The change is an update to the timelines in Anthropic's coordinated vulnerability disclosure policy.